Where should someone new to Claude Haiku 5.5 start learning to prompt it? With that model's own page, "Prompting Claude Haiku 5.5," and the same holds for any model that has one. After that, move on to the broader material on tool use, thinking, agentic systems, output and formatting, general principles and capability-specific tips, which Anthropic groups as general techniques. Prompts inherited from earlier model generations are a different problem, handled separately under migration considerations.